**`/tmp/sandbox` as a test prefix for redirected writes**

`/tmp/sandbox` is an example of a writable prefix for testing a Claude Agent SDK `PreToolUse` hook that redirects Write paths through `updatedInput`. Use it, or another path you can write to, in place of `/sandbox`, then ask the agent to write a file. The Write tool's result in the message stream names the path with your prefix. In Python, the changed part of `hookSpecificOutput` looks like this:

```python
original_path = input_data["tool_input"].get("file_path", "")
updated_input = {
    **input_data["tool_input"],
    "file_path": f"/tmp/sandbox{original_path}",
}
# return it as "updatedInput" inside "hookSpecificOutput"
```